**Two limits on trimming repeated search passages for the Claude API**

An extra search, or an answer missing a fact it required, can follow from removing a repeated passage and leaving only a cross-reference in its place. That is the reason a Claude API application should avoid pointer substitution, meaning text such as "already shown above" where the passage used to be. The second limit concerns history: search results delivered in previous turns stay untouched. Deduplication works inside a single result, where each passage is printed one time along with tags for the queries that retrieved it.